A home-renovation estimator starts slowly while the homeowner gathers photos and measurements, then turns into quick back-and-forth. The developer stores the conversation for an hour at first and worries that shortening this later will discard what is already stored.

With prompt caching on the Claude API, which keeps a repeated prompt prefix for 5 minutes or 1 hour, shortening is safe. Anthropic tested it on the Messages API with no tools on Claude Fable 5.1, Claude Opus 5.5, Claude Sonnet 5.5 and Claude Haiku 5.5. In a conversation cached at 1 hour, a 5-minute request read everything and wrote only its new turn, 12 times out of 12.

The estimator can therefore move to the 5-minute duration, with its lower write price, once replies speed up. Going the other way differs: the first 1-hour request adding a turn to a 5-minute conversation rewrote the whole prompt.